Some AWS STS and IAM calls can hand back credentials that Claude Code's sandbox is unable to mask. For that reason, the sandbox proxy re-signs nothing for those two services except `GetCallerIdentity` until the host is named exactly, for example `sts.us-east-1.amazonaws.com`. Adding the host has a side effect: the explicit list overrides the default, so include every other host the key uses. That list is the `injectHosts` field on the access key ID's `mask` entry in `sandbox.credentials.envVars`.